A training coordinator at a health department keeps emailing new hires to tell them which model to select when they open Claude Desktop. She asks Lena, the organization owner for Claude for government, whether the app can simply begin on the right one.

Lena can use the **Default model** setting of a self-managed seat tier, the bundle of model access and spend limits that her organization created. It sets the model that new chats, tasks, and Code sessions in Claude Desktop start on. The model is chosen from the tier's allowed models, so it must be in **Allowed models** first. Lena goes to **People > Tiers**, opens the tier, and sets it in the **Edit** form. The default applies to users who haven't picked a model or effort level in the model picker, which suits new hires who have made no selection yet.